**Q: Last I heard, variables a hook saves to `CLAUDE_ENV_FILE` reach Bash only. Still true for PowerShell commands in Claude Code?**

In Claude Code v2.1.296 or later, PowerShell commands receive them too. PowerShell never runs the file. Claude Code reads the assignments out of it and copies them into the command's environment. It does this only when every line is a blank line, a `#` comment, or a plain assignment such as `export NODE_ENV=production`. The check covers what every hook in the session wrote and any script you set `CLAUDE_ENV_FILE` to before launch.

Two exceptions remain. A sandboxed PowerShell command receives none of the variables. On Windows, PowerShell commands don't receive a variable whose value contains `/` or `\`, because Git Bash and Windows write paths differently.